Tomás, the IT administrator at an architecture practice, wired company Google accounts into the sign-in for Claude Code. Out of habit he requested `offline_access`, and no refresh tokens came back.

Google ignores that scope. When Google Workspace is the OpenID Connect (OIDC) identity provider for Claude apps gateway, refresh tokens come from `scopes` and `extra_auth_params` in the `oidc` block of `gateway.yaml`:

```yaml
oidc:
  issuer: https://accounts.google.com
  client_id: <your-oauth-client-id>
  client_secret: ${OIDC_CLIENT_SECRET}
  allowed_email_domains: [example.com]
  scopes: [openid, profile, email]
  extra_auth_params: { access_type: offline, prompt: consent }
```

Tomás lists only `openid`, `profile` and `email` as scopes and passes `access_type: offline` with `prompt: consent` as extra parameters. This block comes from the Google Cloud worked example, which is not a supported production deployment. The `${OIDC_CLIENT_SECRET}` form is the Cloud Run one; on GKE the line reads `${file:/secrets/oidc-client-secret}`.